Pruning, in a Claude API computer use agent loop, means taking older screenshots out of the conversation history. It should be done several screenshots at a time, because removing one on every turn invalidates the prompt cache on every turn. A reasonable default keeps the last three screenshots and prunes every 25 turns. Pruning is the recommended method on models without preserved thinking. On models with preserved thinking it invalidates later thinking, so on-demand compaction (in beta) is preferred there.